**Avoiding duplicate tool runs after turning on async tools**

A deploy tool could run twice if an older Claude Managed Agents (beta) client starts every call named in an idle event. With async tools enabled, the agent continues working while calls are open, and more than one idle event can name the same call:

```text
agent.custom_tool_use      E1, deploy
session.status_idle        requires_action, event_ids: [E1]
session.status_running
user.message               "While that runs, draft the release note."
agent.message              the draft
session.status_idle        requires_action, event_ids: [E1]
```

Here call `E1` is listed twice but must run once. The trigger for starting it is its own `agent.custom_tool_use` event, not `session.status_idle`.